While cleaning up a service that produces full transcripts-turned-study-guides from semester-long lecture notes, a C# developer finds a beta client path and a special header, added long ago just to allow very long replies. The service now runs on `claude-opus-5-5`, and she wonders whether that plumbing can go.

It can. On Claude 4+ models, 128k output tokens are native to the Messages API. No `output-128k-*` beta header is needed, and neither is the beta namespace.

In the Anthropic C# SDK, two things are enough. The request goes through the non-beta `client.Messages` path, using `MessageCreateParams` from `Anthropic.Models.Messages`, with the limit raised:

```csharp
Model = "claude-opus-5-5",
MaxTokens = 128000,
```

The call also uses the streaming path. Since both namespaces define a `MessageCreateParams`, her `using` line should change from `Anthropic.Models.Beta.Messages` to match the non-beta call.